**A quick pod health check after deploying the tunnel stack**

Whether you deployed a Claude Enterprise MCP tunnel with Helm, Argo CD, `kubectl apply` or Kustomize, confirm that all gateway pods are up before moving on. List them by label:

```bash
kubectl -n mcp-tunnel get pods -l app.kubernetes.io/component=gateway
```

If any pod differs from the expected value, treat the connection check as not passed and troubleshoot it. The expected value, for every pod in the output, is `2/2` under `READY`. Passing does not yet show that the domain and certificate are right.